`hmdb-database` and `metabolomics-workbench-database` make up the metabolomics group in the skill library of Claude Science, Anthropic's research app for scientists. The first connects to the Human Metabolome Database and looks up any of 220K+ human metabolites, covering properties, biomarker associations, NMR/MS spectra, and pathway membership. The second connects to Metabolomics Workbench, where it searches 4,200+ public metabolomics studies and RefMet nomenclature and runs m/z lookups. Each is a pre-built Python skill that gives database access if enabled.